Claude Code's `settings.json` became editable inside Claude Desktop in v18.19841.1 (2026-12-01). The editor appeared in Settings, under Claude Code, and worked on the file on the computer running the app. Three situations excluded it: third-party deployments, setups where `allowedWorkspaceFolders` is set, and setups where a HIPAA restriction applies.